Hana maintains the settings file that her team copies onto every new laptop. While tidying it, she finds an old line about sending feedback, and nobody on the team remembers what it does.

The line sets `CLAUDE_CODE_SEND_FEEDBACK`, a Claude Code environment variable that controlled Claude-drafted feedback. It was removed on December 7, 2026, together with the Claude-drafted feedback feature itself, so Hana can delete the entry from the `env` key of her `settings.json` file.

One detail applies to any variable deleted from a settings file: removing it doesn't unset it in a session that is already running. The removal takes effect the next time someone launches `claude`.